**Q: Claude Code says auto mode is unavailable. I've been waiting in the same session for it to come back. What should I check?**

Begin with the requirements. All plans and providers qualify. The model must be Claude Opus 4.6 or later, Sonnet 4.6 or later, Haiku 5.5, or a Fable model; on Bedrock, Agent Platform, Foundry, and Claude apps gateway sessions, Opus 4.6, Sonnet 4.6, and Haiku 5.5 each need a minimum Claude Code version. Team and Enterprise administrators can disable auto mode, so check whether any settings file sets `disableAutoMode`.

Two server-side causes remain: Anthropic may have turned auto mode off, or the server may have rejected it for your account. Waiting won't help in those cases, because a session that got either answer keeps auto mode off until it ends. Start a new session later.